**My understanding is that once Claude's IP allowlist is on, a leaked API key is useless to outsiders. True even if one entry is a proxy other people share?**

Not quite. The IP allowlist (beta) makes a leaked key much harder to use, because covered requests must come from a listed address. A shared proxy weakens that protection. When you list a shared proxy's address, an attacker holding a leaked API key or a stolen sign-in could potentially use it through that proxy, since the request would arrive from an address you allowed.

Weigh that risk before adding such an entry. In a Claude Platform organization, setting a short key expiration or moving to Workload Identity Federation, which uses short-lived tokens instead of keys, is safer than allowlisting alone.